**Executing every call that Claude bundles into a batch**

After Claude sends one `batch_tool` request containing several tool invocations, the application has to run each of them and gather the outputs. A Python loop does the work: it reads an invocation's `name`, decodes its `arguments` string, hands both to the existing `run_tool` dispatcher, and appends a dictionary with `tool_name` and `output` keys to a list.

```python
def run_batch(tool_input):
    batch_output = []
    for invocation in tool_input["invocations"]:
        tool_name = invocation["name"]
        args = json.loads(invocation["arguments"])

        tool_output = run_tool(tool_name, args)
        batch_output.append({"tool_name": tool_name, "output": tool_output})

    return batch_output
```

The "Claude with Amazon Bedrock" course names this handler `run_batch`.